Hard-coded account identifiers sit in the `main.go` of a fishing cooperative's catch-report tool, so every deployment needs a rebuild. The Go program authenticates to the Claude API with SPIRE identity tokens (JWT-SVIDs) through Workload Identity Federation, and the developer wants those identifiers to come from the environment.

In the Anthropic Go SDK, the package `github.com/anthropics/anthropic-sdk-go/v2/option` provides `option.FederationOptions`. Anthropic's SPIFFE example fills four of its fields, each from one variable:

```go
client := anthropic.NewClient(
	option.WithFederationTokenProvider(fetchJWTSVID, option.FederationOptions{
		FederationRuleID: os.Getenv("ANTHROPIC_FEDERATION_RULE_ID"),
		OrganizationID:   os.Getenv("ANTHROPIC_ORGANIZATION_ID"),
		ServiceAccountID: os.Getenv("ANTHROPIC_SERVICE_ACCOUNT_ID"),
		WorkspaceID:      os.Getenv("ANTHROPIC_WORKSPACE_ID"),
	}),
)
```

Here `fetchJWTSVID` is the program's own `func(ctx context.Context) (string, error)`, which returns a JWT-SVID fetched from the SPIFFE Workload API. The four fields identify the federation rule, the organization, the service account and the workspace. The rule's `fdrl_...` ID goes in `ANTHROPIC_FEDERATION_RULE_ID`, and each deployment sets its own values.